**My script tried to promote a colleague to owner in Claude Enterprise and got a 400. What makes a role update fail like that?**

Your request asked for a role the API can't assign. In the Claude Enterprise Admin API, `POST /v1/organizations/users/{user_id}` sets only `user` or `managed`. It returns 400 in three situations:

- You try to assign an administrative role: `owner`, `membership_admin`, or `primary_owner`.
- The member you target already holds one of those administrative roles.
- Your organization's identity provider manages roles, through advanced SSO or advanced SCIM provisioning.

The first case is yours. Administrative roles are managed in claude.ai organization settings, so make the promotion there. The same applies in reverse: demoting an owner through this endpoint fails with 400 too.